**Decision guide: does a request fit Real City Map Design for Minecraft?**

Pagespool's plugin Real City Map Design for Minecraft, listed on the Claude marketplace, contains a component called `real-city-map-design-for-minecraft`. The component's description states when it is meant to be used, and a request can be checked against those conditions.

**Is the person asking for a real place in Minecraft?** The description covers a real town, city, neighborhood, street or landmark. Someone who wants their hometown in the game so that they can walk through it matches an example that the description itself gives.

**Is the person asking how to bring a map into the game?** Questions about getting a real map, Google Maps or OpenStreetMap into Minecraft are also named as occasions for using the component.

**Does the expected result match what is promised?** The marketplace listing says that a user names a town and gets a world with its real streets, houses and hills.

**Does the person need an official product?** If so, this plugin does not qualify. Its listing says: "Not an official Minecraft product. Not approved by or associated with Mojang or Microsoft."

**Does the person want to know who is behind it?** The maker is Pagespool, and the plugin's developer tier is Verified. On the Claude marketplace, that tier marks plugins from developers whose identity Anthropic has verified.